**Am I right that Anthropic's web-artifacts-builder skill uses Vite for everything, bundling included?**

Not quite. Vite is part of the stack, but bundling is Parcel's job. The skill, which lives in the anthropics/skills repository and builds complex claude.ai HTML artifacts, lists six technologies: React 18, TypeScript, Vite, Parcel (for bundling), Tailwind CSS and shadcn/ui. Vite appears at setup, where the initialization script creates the React and TypeScript project via Vite. Parcel does the build when `scripts/bundle-artifact.sh` packs the app into a single HTML file. The React version that the skill names is 18.